**Before I commit time to it, what topics does Anthropic's "Building Effective AI Agents" guide cover?**

Its executive summary lists several areas. One is architecture patterns, from single agents to multi-agent orchestration, with guidance on matching a problem to the right pattern or patterns. Another is technical requirements for production-ready agents, including API capabilities, tool integration and memory management. The guide also covers security and compliance frameworks for protecting sensitive data while managing the risks unique to autonomous systems. Implementation strategies address building teams and infrastructure that scale with model improvements. Finally, future-readiness indicators are meant to help readers build systems that grow more powerful as the underlying models improve, without growing more complex.